**New to Cowork. How do I give Claude my Slack export, kickoff notes and screenshots for a spec, and where does the finished file end up?**

Use a working folder. Drag the files into one folder on your machine, then point Claude at it; the folder shows in Claude Cowork's chat bar. An example folder, Design / Checkout-Redesign, holds three files:

```
slack-export-checkout.txt
kickoff-notes.docx
current-flow-screens.png
```

Claude reads from this folder and writes the assembled design spec back to the same place. Keeping all the context together has a practical benefit: the exported threads, the meeting notes and the screenshots all carry equal weight when Claude builds the spec.